**Questions from a team with Java and Rust services that call Claude**

*Can both services use the tool runner?*

Only the Java one can. The tool runner is a beta SDK helper for the Claude API that executes Claude's tool calls and passes the results back. Anthropic's Java SDK provides it as `BetaToolRunner`. The Rust SDK has no equivalent, so the Rust service handles tool use with the manual loop, meaning code you write to process tool calls and results yourself.

*How does the Java service read the final message?*

It iterates until the runner is exhausted and keeps whichever message came last, because Java lacks a shortcut like `until_done()`. Given a `BetaToolRunner` named `runner`:

```java
BetaMessage finalMessage = null;
for (BetaMessage message : runner) {
    finalMessage = message;
}
```

*One of our tools is slow. Will Claude move on to other work in the meantime?*

Not under the runner, where Claude waits for the result of each tool. Continuing to work during a slow call is what async tools provide. They are a Messages API feature, and the runner doesn't support them. If the Java service needs that behavior, it must replace the runner with its own loop, just as the Rust service already has to do for any tool use.

*Is "async tools" just another name for asynchronous functions?*

No. Defining a tool function as async is a matter of your own code, and the API feature is unrelated to it despite the shared word.